Seeing which eval tasks a change flipped requires a result from before the edit and one from after it. Participants in Anthropic's Code with Claude 2026 Workshop W5 therefore run `uv run evals --agent starter --task <subset>` twice, once on each side of editing `agents/starter/agent.py` and redeploying with `uv run deploy starter`, which takes about 15 seconds. They then open the new Console session to read what the agent did. Tasks F1 and R9 are slow, so their baselines are supplied in `evals/baseline_starter.json`. This cycle is the StockPilot iteration loop.